**I expected `mode: "plan"` on an `Agent` tool call to put the subagent in plan mode, but nothing changes. Am I passing it wrong?**

No, the field simply has no effect anymore. In the input of Claude Code's `Agent` tool, the tool that launches subagents, `mode` is deprecated and ignored. The schema still lists values for it (`"acceptEdits"`, `"auto"`, `"bypassPermissions"`, `"default"`, `"dontAsk"` and `"plan"`), but none of them sets anything. A subagent gets its permission mode from the subagent inheritance rules instead.

`team_name` is in the same position: also deprecated, also ignored. If your Python Agent SDK code reads either field from `Agent` tool inputs, don't treat the value as a description of how the subagent actually runs.